**Running several tool calls from one script**

Suppose a task on the Claude API needs a series of tool calls, and a developer wants to avoid a separate round trip through Claude for each one. Claude can instead write a script that contains the calls, and the code execution container runs that script on the server side. Claude receives just the script's final output. The Claude API feature that works this way is named programmatic tool calling.